**Code review: the worker prompt in the Claude Cookbook orchestrator-workers example**

The code under review is the Python worker template from the orchestrator-workers tutorial in the Claude Cookbook (December 19, 2024). An orchestrator LLM splits a task into subtasks, and every worker LLM receives this template filled in for its own subtask:

```python
WORKER_PROMPT = """
Generate content based on:
Task: {original_task}
Style: {task_type}
Guidelines: {task_description}
Return your response in this format:
<response>
Your content here, maintaining the specified style and fully addressing requirements.
</response>
"""
```

**What works.** Two fields carry all the variation. In the sample run for an eco-friendly water bottle description, `{original_task}` was identical for every worker, and only `{task_type}` and `{task_description}` changed. The results still diverged widely in format, length and tone: one long structured spec sheet, one short emotional narrative and one benefits pitch divided into sections.

**Comment 1: the context has no slot.** The caller supplies a `context` dictionary with `target_audience` and `key_features`, and `process` unpacks it into the formatting call:

```python
worker_input = self._format_prompt(
    self.worker_prompt,
    original_task=task,
    task_type=task_info["type"],
    task_description=task_info["description"],
    **context,
)
```

Neither this template nor the orchestrator template includes `{key_features}` or `{target_audience}`. The sample run listed "plastic-free" as a key feature, but the lifestyle worker wrote about a recycled-plastic bottle, and the technical worker gave the bottle a recycled polypropylene cap. Consider adding both placeholders to the templates.

**Comment 2: invented specifics.** The input named no product, model or test result. The workers nevertheless wrote the name "EcoFlow Pro", the model number EF-750-INS, a list of certifications and carbon figures such as 2.8 kg CO₂e per unit. All of it is generated example copy rather than data anyone provided, so it needs replacing with real product information before use.